Mei works from a desktop app rather than a terminal. She wants to pick an advisor model by typing a command, and a teammate who builds on the Agent SDK wants to reload plugins from his command list.

Claude Code 2.1.260 covered both requests. It added a text form of `/advisor` for the desktop app, Remote Control and other headless sessions, meaning those run with `-p` or through the Agent SDK. The command has three forms:

```
/advisor
/advisor <model>
/advisor off
```

The release also added `/reload-plugins` to headless sessions. As a result, that command appears in the Claude Code Desktop and SDK command lists, which is where Mei's teammate finds it.